Microsoft Entra ID refuses to issue a token for an audience it doesn't know, and it knows only audiences that exist in the tenant as an app registration backed by a service principal. Azure workloads federating to the Claude API therefore depend on a registration made before their first token request. One is enough, since all workloads in the tenant share it. Skip it and requests end in "resource not found in tenant", coded `AADSTS500011` at the Entra token endpoint or `AADSTS50001` at managed identity endpoints. That shared registration is the Claude API token audience.